**No Social Studies standard turns up in the Knowledge Graph. Does k12-lesson-plan-creation stop?**

It keeps going. The instruction in the `k12-lesson-plan-creation` skill, from Anthropic's k12-teacher-skills repository, is "Do not halt generation." If the Learning Commons Knowledge Graph yields no Social Studies standard, Claude is told to align the lesson to the most relevant state-specific standard from its training knowledge. It is also told to add a brief note in this form: "Standard lookup not available for [state/code]." The bracketed part stands for the state or the standard code involved, and the note shows the teacher that the standard did not come from the lookup.